Makers who want their own hardware to talk to the Claude desktop apps over Bluetooth LE are not tied to one board or to Anthropic's example firmware. A Raspberry Pi fitted with a BLE dongle will do, as will an nRF52, an ESP32 or an Arduino, provided it advertises the Nordic UART Service and reads JSON objects separated by newlines. The specification to follow is the Hardware Buddy BLE Protocol, written up in the REFERENCE.md file of the GitHub repository anthropics/claude-desktop-buddy, and nothing else from that repository is needed to build against it.